Strange logins turned up on the machine that carries a golf-course booking company's link to Claude. The link is shut down and its keys are gone, so the engineer plans to reinstall on that same machine tonight. The plan skips a step.

Setting up a replacement for a compromised MCP tunnel in Claude Enterprise begins with the infrastructure: if a cluster or host could be compromised, rebuild or replace it. Suspicion is enough, and this comes before any installation.

After that, choose your files. A tunnel whose banner said "This is a beta tunnel" needs a new `values.yaml` on Helm or a new directory on Docker Compose. Helm values or a `.env` that you keep must be updated with the new tunnel's ID and domain. Then follow the Helm setup or the Docker Compose setup, with new tokens and a new certificate authority (CA).